The Norton plugin's listing in the Claude marketplace has a "Tools" heading with seven names under it, in this order:

- `cybersafety_scam_check`
- `cybersafety_threat_advisor`
- `product_kb_support`
- `message`
- `email`
- `troubleshooting`
- `recommendations`

Norton describes the plugin in that listing as bringing real-time, AI-powered scam detection into conversations with Claude.